**Update External Key**

Update External Key is the operation in the Claude API's beta organization endpoints that modifies an existing external key config. It uses the `POST` method on the path of one config, identified by `external_key_id`:

```
POST /v1/organizations/external_keys/{external_key_id}
```

The update is partial. Any field that the request omits is left unchanged, so a request needs to carry only the fields that are meant to change.